An IT finance lead keeps a planning sheet with two columns for her company's Claude Enterprise costs: one for people who ask questions, and one for people who hand off larger tasks. As the company moves to unified Claude, she wonders how to fill them in.

The two columns made sense when chat and Claude Cowork were separate and a member started in one or the other. Unified Claude brings them together. Every conversation now begins in the same place and moves into agentic work, where Claude runs code or works with files and returns finished work, when the task calls for it. Her organization is therefore budgeting for a single mix of chat and agentic work, and the tasks that members bring determine its shape. She can plan around that one mix, using the usage and spend data in the Claude Enterprise account as her baseline.